An engineer on a recipe-generation app has a two-model prototype that costs less than production, which still runs one Claude model at its original settings. She wants to know whether beating production is enough to ship it.

It is the wrong comparison. In an eval-driven cost-reduction search on Claude, a multi-model topology (a team of models) is judged against the model×effort frontier: the best cost-and-score points already found by walking single models across effort levels earlier in the search. The test question is "does this beat what the effort dial gives for free?"

She should run the single-model walk on her eval if she hasn't, then place the prototype's cost and score beside those results. If one model at a lower effort level matches the score for the same or less money, the prototype has not cleared the bar.